**Q: Claude Code keeps overwriting my clipboard whenever I highlight something. Can I stop that, and how do I copy afterward? And won't Ctrl+c cancel Claude's response?**

That is Copy on select. In Claude Code's fullscreen rendering (research preview), selected text goes to your clipboard automatically on mouse release. Toggle Copy on select off in `/config` to stop it.

With it off, press `Ctrl+Shift+c` to copy manually. `Cmd+c` also works on terminals that support the kitty keyboard protocol, such as kitty, WezTerm, Ghostty, and iTerm2.

On your last point, `Ctrl+c` changes meaning while text is selected. As long as a selection is active, it copies instead of cancelling.